**I'm writing error-handling tests. What exactly comes back if `{"type": "disabled"}` is sent as the thinking setting for Claude Sonnet 5.5?**

The Claude API returns a 400 `invalid_request_error` with this message:

```text
To turn thinking off on this model, send "thinking": {"type": "between_tools"} instead of {"type": "disabled"}. The model does not think before responding. The short updates it writes between tool calls come back as thinking blocks.
```

Claude Sonnet 5.5 can run without up-front thinking, but it uses the `"between_tools"` type for that and refuses `"disabled"`. The request your test should treat as correct sends `{"type": "between_tools"}` at `high` effort or lower. Note the last sentence of the message too: a valid thinking-off response from Claude Sonnet 5.5 may still contain `thinking` blocks.